The day before submitting her team's Zoom App for listing, Ingrid, the QA lead, wants a final list to test against.

The Zoom Apps security guide in the partner-built Zoom plugin (anthropics/knowledge-work-plugins) has a Marketplace security review checklist with ten items. All OWASP security headers are set on every response. HTTPS is enforced, with no HTTP endpoints. OAuth flows use PKCE (Proof Key for Code Exchange). The `state` parameter is validated on OAuth callbacks. Tokens are stored server-side and never in the frontend. Token refresh is implemented, because tokens expire in 1 hour. Cookies carry `SameSite=None; Secure`. The Content Security Policy allows `frame-ancestors zoom.us *.zoom.us`. No sensitive data is logged to the console in production. All secrets come from environment variables, with no hardcoded credentials. Ingrid can turn each item into a pass-or-fail check.